**Comparing Three Places to Put Text in Claude Managed Agents**

Text that shapes a Claude Managed Agents session can arrive by three routes, and they differ in timing and reach.

| Route | When it is supplied | What it does |
| --- | --- | --- |
| `system` field | On the agent definition | Sets the top-level system prompt, fixed for the session's lifetime |
| `system.message` event | During the session | Appends privileged system-level context for this turn and every turn after it |
| `user.message` event | During the session | Sends a message from the user |

Take a language-tutoring agent. Its standing role as a Spanish tutor belongs in `system`. A student's question about verb endings is a `user.message`. When the application decides halfway through that the tutor should play a shopkeeper for the rest of the lesson, the `system` field is no help, since it cannot change mid-session. A new persona is a job for `system.message`, as are revised constraints and context fetched at runtime.

The shopkeeper instruction joins the system context as a `role: "system"` turn. It is added on top of the tutor prompt and does not replace it. The event also requires a supported primary model: Claude Sonnet 5.5 and later qualify, while Claude Sonnet 5 does not.

Both event routes share one endpoint, `POST /v1/sessions/{id}/events`. It also receives the other four events an application can send: `user.interrupt`, `user.tool_confirmation`, `user.custom_tool_result` and `user.define_outcome`.